Two foremen at a fencing company send in their weekly hours. One sheet lists clock-in and clock-out times with a total at the bottom. The other has only a total for each person. The owner asks Claude whether it can simply use the totals.

The payroll-prep skill in Anthropic's Small Business plugin treats the two uploads differently. When a sheet is already totaled but punches (the in and out times) exist, Claude still recomputes the hours from the punches. When only totals exist, Claude uses them and says so. The anomaly checks that depend on punch times will not run on those hours, and the skill holds that the owner should know which safety nets are off. Claude recomputes the first crew's hours, takes the second crew's totals as given, and tells the owner about the skipped checks.